`group_type=files` is a valid filter on the organization and workspace list endpoints of Claude Platform's Rate Limits API, yet its response has an empty `data` list. The values `skills` and `token_count` behave the same way. Neither list endpoint returns the limits for the Files API, the Skills API, or the Token Counting API, so an empty result for these three categories shouldn't be read as evidence that those APIs are unlimited.